How can a Claude SDK retry a refusal when your app contains no retry code? The SDKs have a layer that wraps each request, running code ahead of the send and again once the response is back. You can put your own code in that layer, which is called SDK middleware. The beta client-side fallback feature uses it to resend a refused Messages API request to the next model on your list. The Python, TypeScript, C#, Go, Java, PHP, and Ruby SDKs include this fallback middleware.